**Skills and commands in Claude Code: effect on the cache**

Skills and commands inject their instructions as user messages at the point where you invoke them. Nothing earlier in the Claude Code conversation changes, so the prompt cache, which reuses the unchanged start of each request, is kept. An exception applies to a skill or command whose `model` value applies: invoking it can be a model switch for that turn.